"Modern", "legacy" and "dual-era" are the three terms that the Model Context Protocol (MCP) specification uses for interoperability across protocol revisions. Modern covers revision `2026-07-28` and later, which convey version, identity and capabilities as per-request metadata. Legacy covers `2025-11-25` and earlier, which establish a session with an `initialize` handshake. Dual-era describes an implementation that supports both modern and legacy versions.